**Q: How do I get token counts and failures per model call out of a Managed Agents session on Bedrock?**

Read the model request span events. In Claude Managed Agents on Amazon Bedrock (beta), a session emits `span.model_request_start` when the agent initiates a model request and `span.model_request_end` when that request completes. The end event has the fields you want:

- `model_request_start_id`: the id of the matching start event, for pairing the two.
- `is_error`: a boolean or null, telling whether the request resulted in an error.
- `model_usage`: the token usage for that request.

Each event also has a `processed_at` timestamp, for when the request started or completed. To fetch only these events, pass both types in the `types[]` filter of `GET /anthropic/v1/sessions/{session_id}/events`.